**`list_invoices` and `list_expenses` in Zoho Books**

`list_invoices` is the Zoho Books tool that the report-builder skill in Anthropic's Small Business plugin uses for invoiced revenue. It is called by date range with this option to get the summed total:

```
response_option=3
```

Revenue by customer uses `customer_id`, and revenue by item uses `item_id`. For sales by customer or product, invoices are grouped by `customer_name` or by line `item_name`, and `list_sales_orders` covers orders not yet invoiced. Expenses come from `list_expenses` by date range, grouped on `account_name` or `vendor_name`.